**Glossary of stopping and removing verbs: archive, delete, redact, pause, cancel**

Claude Models on Google Cloud (Anthropic managed) names its Google Cloud IAM permissions in the form `resource.verb`. Memory stores, deployments and dreams each support a different set of verbs for ending or removing things. Every action below is open to `roles/claude.user` and `roles/claude.admin` and closed to `roles/claude.viewer`.

**Archive.** All three resources have it: `POST /v1/memory_stores/{memory_store_id}/archive` (`memoryStores.archive`), `POST /v1/deployments/{deployment_id}/archive` (`deployments.archive`) and `POST /v1/dreams/{dream_id}/archive` (`dreams.archive`).

**Delete.** A whole store is removed with `DELETE /v1/memory_stores/{memory_store_id}` under `memoryStores.delete`. The eight deployment permissions contain no delete, and neither do the five Dreams permissions.

**Redact.** This applies to a memory version, through `POST /v1/memory_stores/{memory_store_id}/memory_versions/{memory_version_id}/redact`. No permission carries the verb in its name. The route needs `memoryStores.update`, the permission that also covers `POST /v1/memory_stores/{memory_store_id}`.

**Pause and unpause.** These are deployment verbs with one permission each: `deployments.pause` for `POST /v1/deployments/{deployment_id}/pause` and `deployments.unpause` for the matching `/unpause` route. Their neighbor `/run` needs `deployments.run`.

**Cancel.** A dream is canceled with `POST /v1/dreams/{dream_id}/cancel` under `dreams.cancel`. Dreams is a research preview feature, and access has to be requested.

For contrast, creation looks the same everywhere, as a `POST` to the collection: `/v1/memory_stores` (`memoryStores.create`), `/v1/deployments` (`deployments.create`) and `/v1/dreams` (`dreams.create`). A deployment is changed with `POST /v1/deployments/{deployment_id}` under `deployments.update`. Reading dreams uses `dreams.get` (`GET /v1/dreams/{dream_id}`) and `dreams.list` (`GET /v1/dreams`), which a Viewer does hold.